Where does an administrator go to require, for example, customer-owned storage for new Claude Platform workspaces, or to drop that requirement later? Open the Claude Console, go to the Data retention page, and pick **Organization** rather than a single workspace at the top. There you find **Policy for new workspaces**, the optional policy that makes new workspaces use the controls of Enterprise Frontier Safeguards (EFS, in beta).